# Troubleshooting: `Issuer mismatch in authorization server metadata` in the MCP Inspector

**Symptom.** OAuth discovery stops with `Issuer mismatch in authorization server metadata`.

**Cause.** The MCP Inspector enforces RFC 8414 §3.3: the `issuer` value in an authorization server's metadata has to equal the URL for which that metadata was fetched. A mismatch is sometimes deliberate. Microsoft Entra ID's multi-tenant `organizations` and `common` endpoints name a `{tenantid}` template, which does not match.

**Diagnosis.** Add `--oauth-debug` to the Inspector CLI, or to `mcpdo connect`. Each OAuth step is written to stderr as it happens, even under `--quiet`. The output covers the metadata URLs with their statuses, the client registration request and response, the authorization URL, and the token request and response. Tokens, codes, verifiers and client secrets are redacted.

**Fix.** If you trust the authorization server, check **Skip issuer metadata validation** under Server Settings → OAuth Settings, or set `oauth.skipIssuerMetadataValidation` in the catalog file. The setting applies to one server, and the Inspector never enables it for you. Only metadata discovery is relaxed. The RFC 9207 check of `iss` on the authorization response keeps running.

**If the setting seems to have no effect.** Look at **Resource AS Expected Issuer** (`oauth.expectedIssuer`). It belongs to enterprise-managed authorization, where a sign-in at an enterprise identity provider is exchanged for a grant called an ID-JAG and redeemed at the resource authorization server. The setting restricts the client credentials to the authorization server that you name. If the issuer differs, the Inspector halts ahead of the ID-JAG exchange, mints no ID-JAG and sends no client credential. For as long as an expected issuer is set, **Skip issuer metadata validation** is ignored for that server.